Someone who wants to build, test and explain automated decisions from within Claude, and whose decisions live in a Taktile workspace, can bring that workspace into Claude through a connector. Taktile's listing presents the platform as one for financial services teams. The connector that does this is the Taktile plugin, offered in the Claude marketplace on claude.com.